**I did an Anthropic Interviewer session a while back and another one recently. I assumed one set of privacy terms covers both. Is that right?**

Not necessarily, because the description that applies depends on the date you completed each session. Anthropic Interviewer, the research survey tool on consumer plans such as Claude Free, Pro, and Max, has its data handling explained in two separate Anthropic Privacy Center articles. One applies to sessions completed on or after September 29, 2026. The other applies to sessions completed at other times. If your earlier interview finished before September 29, 2026 and your recent one finished on or after that date, read each article for its matching session.